An app running in the Zoom client's embedded browser has three routes to data. The frontend can call SDK APIs, the backend can call the REST API, or the app can read the `X-Zoom-App-Context` header that Zoom sends when it loads the frontend. These routes are named the contextual, server-side and header data access layers, in that order, by the Zoom Apps architecture guide. That guide ships with the Zoom plugin's zoom-apps-sdk skill in anthropics/knowledge-work-plugins.